**Functionize MCP: A Plugin in the Claude Marketplace**

Functionize MCP is a plugin that appears in the Claude marketplace on claude.com. According to its listing, it does two things. It connects Claude to the hosted Functionize MCP server, and it bundles skills for driving that server well. The listing names three areas that those skills cover: test authoring, session management, and agent-orchestration workflows.

The plugin's contents divide into two kinds of component. The first is a connector, which is the part that links Claude to an outside service. This connector is named Functionize, and the address it connects to is mcp.functionize.com.

The second kind of component is the skill, the part the listing describes as bundled for driving the server well. Functionize MCP carries two of them. One is called `functionize` and the other is called `functionize-prompting`.

The `functionize` skill is for operating and referencing the Functionize Agentic Studio test platform together with that platform's conversational agent session. Its description also says when it should be activated: whenever the user mentions Functionize or the Functionize agent session.

The full inventory of the plugin is therefore three items: one connector pointed at mcp.functionize.com and two skills whose names both begin with the word functionize.